The prefix check in preserved thinking on the Claude API verifies that the conversation before a replayed thinking block, including `system` and `tools`, is unchanged. Per-model system prompts or tool sets fail it, even when each one is fixed, whenever a model that runs the check reads blocks from another model that runs it. Any two models where one checks the other's blocks must therefore receive the same `system` and `tools`. Any other model can keep its own, provided they stay unchanged across that model's turns.